`client.beta.messages.thread(...)` in the Anthropic Python SDK creates the helper for message threads, the beta feature that keeps a conversation on the server briefly. The call itself sends no request. Each `thread.send(...)` delivers one turn and returns a message whose `content` blocks are read in the normal way.

```python
client = anthropic.Anthropic()

thread = client.beta.messages.thread(
    model="claude-opus-5-6",
    max_tokens=1024,
    cache_control={"type": "ephemeral"},
    system="You are a support agent for Acme. Keep replies short.",
)

reply = thread.send({"role": "user", "content": "Hi! I have a question about an order."})

for block in reply.content:
    if block.type == "text":
        print(block.text)
```